The new certificate is in place, yet the site-reliability engineer for a pharmacy chain's shelf-planning assistant can't say whether some older running copies still present the previous one. Her Claude Enterprise MCP tunnel is a Helm install named `mcp-tunnel` in three clusters, with a server certificate that she supplied and has just renewed from a new certificate authority (CA).

To stop serving the old certificate, she restarts the deployment in each cluster:

```bash
kubectl -n mcp-tunnel rollout restart deployment/mcp-tunnel
```

She then lists the gateway pods:

```bash
kubectl -n mcp-tunnel get pods -l app.kubernetes.io/component=gateway
```

Two things must be true before she moves on: the rollout has ended, and the listing shows no old pod. All three clusters need this before the tool-call test, and the old CA stays unrevoked until that test passes.